The `get_stock_price` definition below is an example of a poor Claude API tool definition. Its one-sentence `description` is too brief, and the `ticker` property has a type but no `description`, so Claude is left with many open questions about the tool's behavior and usage. A good version explains what the tool does, when to use it, what data it returns, and what `ticker` means.

```json
{
  "name": "get_stock_price",
  "description": "Gets the stock price for a ticker.",
  "input_schema": {
    "type": "object",
    "properties": {
      "ticker": {
        "type": "string"
      }
    },
    "required": ["ticker"]
  }
}
```